Suppose a schema allows `approved` and the JSON from the Claude API reads `Approved`. Note the model before going further, because some structured outputs problems have causes that aren't the same across model versions. Enum values with different capitalization are an example of a cause that differs on Claude 5.5 and earlier models.